**Two ways around the Bedrock address error, and its two wordings**

Starting a new session, or resuming the saved one in a terminal on the host, lets a Claude Desktop user carry on when an SSH resume fails over Amazon Bedrock's address and no fix has been applied. The wording depends on the version. Versions before 19.9903.0 begin the message with `A resumed session can only use Amazon Bedrock's own address`. From Claude Desktop 19.9903.0, it reads `Resumed sessions need Amazon Bedrock's own address, which isn't set on the host.`